Start without blocking, deliver later, wait on request: a coding agent that delegates through Claude Fable 5.1 needs all three so its lead is not stuck behind each subagent. In practice the launch tool hands control back at once, finished results arrive in subsequent `user` messages, and a dedicated tool lets the lead pause for a result. Together they make up non-blocking delegation. The lead will still often choose to wait.